# Ask an engineer: can I reuse an old MCP snippet?

*"A blog post gave me the Claude MCP connector JSON below. I may build on the Messages API or on Managed Agents, possibly through Microsoft Foundry. Can I paste it in?"*

```json
{
  "mcp_servers": [
    {
      "type": "url",
      "url": "https://mcp.example.com/sse",
      "name": "example-mcp",
      "authorization_token": "YOUR_TOKEN",
      "tool_configuration": {
        "enabled": true,
        "allowed_tools": ["tool1", "tool2"]
      }
    }
  ]
}
```

Update it first. The MCP connector, a beta feature for reaching remote Model Context Protocol (MCP) servers, once kept tool settings inside the server definition, as your snippet does. That layout belongs to the deprecated `mcp-client-2025-04-04` version, and its migration target is `mcp-client-2025-11-20`.

Three fields are affected, and each has a successor:

- The `tool_configuration` object gives way to an MCPToolset, which is a `"type": "mcp_toolset"` entry in the `tools` array.
- The boolean `tool_configuration.enabled` is now `default_config.enabled`, so a disabled server uses `"default_config": {"enabled": false}`.
- The `tool_configuration.allowed_tools` array turns into the allowlist pattern. Set `default_config.enabled` to `false`, even though your snippet says `true`, and enable each wanted tool in `configs`.

Your choice of product determines where the server details live. On the Messages API, you send `mcp_servers` and its matching `mcp_toolset` with each request. Managed Agents has you declare the MCP servers on the agent instead.

The platform may decide for you. Managed Agents supports MCP servers in beta, for all models, on the Claude API, Claude Platform on AWS, and Claude Models on Google Cloud (Anthropic managed). For Microsoft Foundry, only the Messages API is listed, so plan on the per-request form there.